A flight-logbook site for private pilots added Claude as a login option. Its developer then wrote a help article telling new members to go and search Claude for the logbook's connector, because pilots kept asking why Claude couldn't see their hours.

The gap is expected. With signing in with Claude, a beta service on Claude Platform, logging in to your product identifies the person to you, but it doesn't add your connector to Claude. Adding the connector is a separate action.

The recommended approach replaces the help article with a button. On the page that pilots see right after sign-in, place a **Connect to Claude** button and link it to the connector's listing URL, `https://claude.ai/directory/connectors/SLUG`, with `SLUG` replaced by the listing's slug. Endpoints, parameters, and behavior can change during the beta.